**Most user questions touch two or three tools, yet our MCP servers expose dozens. What's the recommended pattern?**

For large tool sets, meaning dozens of tools across several servers, consider enabling `defer_loading` together with the Tool search tool. That pairing surfaces only the tools relevant to each query. In Claude's MCP connector (beta, Messages API), you can set it through `default_config` on a server's `mcp_toolset` entry in `tools`:

```json
{
  "type": "mcp_toolset",
  "mcp_server_name": "mcp-server-2",
  "default_config": {
    "defer_loading": true
  }
}
```

Each server has its own toolset, so you can defer one server's tools and leave another toolset without the setting. Keep tool descriptions clear and specific too, because models such as `claude-opus-5-6` select among many tools by name and description.